Stop, or score a miss and keep going? Anthropic's ticket routing guide gives a different answer for each setting when Claude declines to classify a ticket. In live routing there is nothing complete to extract a summary and intent from, so the Python function halts with an error. During testing, a single declined ticket shouldn't end the run, so the function reports `False` for correctness instead. Both branches are triggered by a Claude API response whose `stop_reason` is `"refusal"`.

```python
if message.stop_reason == "refusal":
    raise RuntimeError("Claude declined to classify this ticket.")  # deployed
```

```python
if message.stop_reason == "refusal":
    return "", "", False, usage  # under evaluation
```